**How to update your display and your history after a fallback**

This procedure is for applications that use Resumable Messages (beta) on the Claude API, where another model has taken over a turn that Claude refused. The handover is marked by a `fallback` content block in the `assistant` message. Treat what the user sees and what you send in `messages` as two separate records, because they change in different ways.

1. **Find the superseded text.** Look at the refused output ahead of the `fallback` block. Any text there with no tool result after it gets started again by the new model, after the `fallback` block. That leaves an older copy in the turn.
2. **Take the older copy off the screen.** The user should read only the version that the second model wrote.
3. **Leave the older copy in `messages`.** The removal is for display only. The conversation history still holds that text block.
4. **Return complete blocks untouched.** On each later request, send every complete content block back just as the API delivered it. Don't trim, merge or rewrite blocks to match the cleaned-up display.
5. **Keep the beta header.** Later requests must still carry `resumption-2026-10-08`.

As an example, a user asks for a long report. The first model completes a text block with the introduction and then refuses, having made no tool calls. The second model writes its own introduction after the `fallback` block and carries on. The screen shows one introduction, the second. The `assistant` message that goes back on the next request holds the first introduction, the `fallback` block and the new text, all unchanged.